**Our connectors in claude.ai already work, and we just brought up one more install of the same MCP tunnel. Surely that counts as tested?**

The connectors carry over, but the proof doesn't. For another install of an existing Claude Enterprise MCP tunnel, skip each server that already has a connector. Then have a member repeat the tool call until the `mcp-proxy` log of this install shows `request completed` with status `200` or `202`. A success in another install's log doesn't meet that condition.

When the tunnel runs on several clusters or hosts, read the log on each one and repeat the call until each shows a new line. The exception is when your procedure names the install to test.